Whom do you ask? A developer of a screenplay-formatting tool has two questions drafted and no recipient: how to have requests not retained, and whether that would extend to Claude Opus 5.6.

For Claude Models on Google Cloud (Anthropic managed), the Claude API that Anthropic runs behind a Google Cloud project, both questions go to the Anthropic account representative. The first is a request for zero data retention (ZDR). The second asks whether the organization qualifies to use Covered Models under ZDR. Covered Models, including Claude Opus 5.6, otherwise require 30-day data retention.

If the organization doesn't qualify, two paths remain for workloads that need ZDR. The developer can keep them on a model without the 30-day requirement, or look at the other ways to use a Covered Model.